**A secret manager applies to new vault credentials only**

A secret manager, once configured for self-hosted Claude Managed Agents, takes over from the database as the place where the server keeps the secret of each new vault credential. Configuring it moves nothing that already exists. Any secret that the server stored before the change stays in the database. A deployment that adds a secret manager after creating credentials ends up with secrets in both locations.